Reading is all that an Admin API key can do with telemetry destinations in the Anthropic Terraform provider; creating, changing, or deleting one is not possible with that key. The credential for those tasks is a profile (an `ant` CLI login) with the `org:admin` scope. The provider asks for that same kind of profile for service accounts and for federation resources.